A postdoc planning a binder screen has room to install several programs that predict how a designed protein sits against its target. He wants to know the minimum, and whether extra ones are worth the effort.

The Binder Gauntlet guide in Anthropic's `anthropics/life-sciences` repository requires at least two structure-prediction tools for screening, chosen from AlphaFold2-multimer (ColabFold), Boltz-2, Chai-1, ESMFold2 and Protenix. Each design in the finished panel carries interface-confidence scores from at least two such programs, along with a check that the programs agree on the pose.

In this workflow, Claude uses two predictors during design. The guide says that ideally one or two more are held back for the final check. Two is therefore his minimum, and a third or fourth predictor gives him the held-out check.